**I assume the Pillow license reproduced in the anthropics/skills notices disclaims warranties, so the authors aren't on the hook if it costs me data. Correct?**

Correct, according to the license's own wording. The MIT-CMU License (HPND) text, reproduced for Pillow 11.3.0 in the THIRD_PARTY_NOTICES.md file of Anthropic's anthropics/skills repository, says that Secret Labs AB and the author disclaim all warranties with regard to the software, including all implied warranties of merchantability and fitness. It also says they are in no event liable for special, indirect or consequential damages, or for any damages whatsoever resulting from loss of use, data or profits. That exclusion covers actions of contract, negligence or other tortious action arising out of or in connection with the use or performance of the software.